Aisha kicked off a long regression run on Kobiton for her company's travel app and has no wish to refresh a dashboard until it ends. She would like someone to tell her what is going on. The monitor-test-run skill in the Kobiton Testing plugin, listed in the Claude marketplace, watches a running Kobiton test run and narrates it to the user. It begins by reading the organization's live-remediation flag up front. It then polls the run, checking it repeatedly until every execution is terminal, meaning each has reached a final state. It also surfaces the live-remediation URL to the user. For Aisha, that means a running account of the test run in Claude that continues until the last execution has finished.